**Q: How much more code are Anthropic's engineers shipping, and why would security care?**

Anthropic Deputy CISO Jason Clinton gave a figure in his July 21, 2026 article "How Anthropic secures its AI-native software development lifecycle": the company's software engineers on average shipped 8x as much code per quarter as they did from 2021 to 2025. The security consequence, as he put it, is that reviews, monitoring and other security processes needed to scale alongside the increased pace. If they didn't, he wrote, the situation "becomes a formula for bottlenecks," and he cited Amdahl's Law for that point.